**Q: The sample prompt for Astronomer Data Agents loads data into Snowflake, so I assumed that's the only warehouse it works with. We use BigQuery. Are we out of luck?**

No, BigQuery is supported. The Claude marketplace listing for the Astronomer Data Agents plugin says that it supports 25+ warehouse backends, and it names three of them: Snowflake, BigQuery, and PostgreSQL. Snowflake does appear in one suggested prompt, "Write a DAG that loads CSV files from S3 into Snowflake on a daily schedule" (a DAG is an Apache Airflow pipeline definition), but that prompt is one example and Snowflake is one backend of the 25+.